The crisis helplines that Claude surfaces are not limited to voice calls. Many of them offer text messaging and online chat alongside traditional phone support, and a person can pick whichever channel feels most comfortable. This is true of many helplines rather than all, so it is worth checking what a given service offers. Claude's crisis resources also include an optional safety plan from the nonprofit Koko, which is a digital tool that can be used as well.